The maker of a garden-planning app wants to give the soil-research agent $1 and the layout agent $3, and is searching for a place to enter both numbers. The agents run as threads of one multiagent session in Claude Managed Agents (beta).

Per-thread caps do not exist. The session has a single budget that all threads share, set at creation; in the Python SDK, $4 is written as `"400"` cents:

```python
session = client.beta.sessions.create(
    agent=agent.id,
    environment_id=environment.id,
    budget={
        "type": "limit",
        "max_list_cost": {"amount": "400", "currency": "USD"},
    },
)
```

Threads pause independently as the shared cap is reached. The layout thread may already be paused at `budget_reached` while the soil thread is still completing its in-flight request. Each thread's own `usage` shows its share, though the session figure is the one enforced.